**Pull request description: one Google Cloud project per untrusted workload**

**Summary**

This change splits our self-hosted Claude Managed Agents deployment (beta) on Claude Models on Google Cloud (Anthropic managed) into two Google Cloud projects. On this platform we write our own worker, the process that calls the Environments Work endpoints and serves agent sessions.

**Current layout**

Two workloads run untrusted code: one executes community-submitted plugins and the other runs scripts uploaded by trial users. They share a single project, and each has its own workspace.

**Why that layout doesn't separate them**

The worker's IAM role applies to every workspace in the Google Cloud project. The plugin worker can therefore reach the trial-user workspace, and the reverse is also true. Adding workspaces inside the same project places no limit on what a worker can reach. The unit of separation for untrusted workloads on this platform is the project.

**Changes**

- The plugin workload moves to a new project with its own worker.
- The trial-user workload stays in the existing project, which now holds nothing else that is untrusted.
- Tool calls in both projects move to an execution location with no route to the cloud metadata server and no access to the worker's cloud credentials.

**Note for reviewers**

The third change is not specific to Google Cloud. Tool calls should be cut off from the metadata server and the worker's cloud credentials on any cloud platform through which Managed Agents is used. It belongs in this pull request because the split leaves each worker's role project-wide within its own project.

**Follow-up**

Any future untrusted workload gets a new project rather than a new workspace.